**The saved prompt of a scheduled task and fire text**

The saved prompt of a Claude Code cloud scheduled task (formerly a routine, in research preview) decides whether the task acts on fire text, meaning the `text` value sent to its `/fire` endpoint. Fire text arrives inside a `<routine-fire-payload>` block, and the prompt must opt in by referencing that payload explicitly. An example of such a prompt:

```text
Investigate the alert described in the routine-fire-payload block
```

Without a reference of this kind, the task treats the text as inert context.